**AMA licensing and bundled CPT data**

CPT descriptors are AMA-licensed, and that shapes what Anthropic distributes in the anthropics/healthcare GitHub repository. The consequence is stated in one skill's README: "no CPT data ships with this skill or its connector by default." The connector in question is the optional `cpt_codes` connector, and the skill is `procedure-coding`, the component of the Claude for Healthcare plugin that assigns CPT and HCPCS Level II codes from encounter documentation.